An analyst at a sequencing core facility finds that each step on a large single-cell RNA-seq matrix runs slowly. Thousands of its genes show up in only a handful of cells, and he wonders whether dropping them is worth the trouble.

Gene filtering addresses this. The scverse QC guidelines that ship with the single-cell-rna-qc skill in Anthropic's bio-research plugin list three benefits of removing rarely detected genes: the dataset gets smaller, computation gets faster, and noisy genes are removed. The procedure comes after cell filtering and drops genes detected in fewer than 20 cells. One cost is noted alongside the benefits: very rare markers may disappear, so the guidelines suggest a cutoff of 10 cells for studies of rare populations. The analyst's client is not studying rare cells, so he uses 20.